Tokens are piling up in the config file of a recruiting tool's scheduling agent. There is an OAuth login for a calendar MCP server, a fixed bearer token for a second MCP server, and an API key that a video-call SDK expects. The developer wants one proper home for them.

Vaults are that home in Claude Managed Agents (beta). A vault stores credentials such as MCP authentication and API keys for CLIs and SDKs. There are three credential types:

- `mcp_oauth`
- `static_bearer`
- `environment_variable`

The calendar's OAuth login is stored as `mcp_oauth` and the fixed token as `static_bearer`. The video-call key goes in as `environment_variable`, the type meant for a non-MCP API or CLI that needs a secret, and it is substituted at egress. Vaults and credentials fall under the `managed-agents-2026-04-01` beta header, which the SDK adds to `client.beta.vaults.*` calls automatically.